When several channel leads need to write from one set of brand files, the way to arrange it in Claude is to share the project that holds the files, an option on Team and Enterprise plans. Review the contents before inviting anyone. The project's files can be opened by every person who receives access, so embargoed material that is not yet meant for them should stay outside the project.